Raw bytes sent as a request body through the client's HTTP methods need attention when a project moves the `anthropic` Python SDK from 0.x to 1.x. Literals written as `b"..."` and `.encode()` results are visible on the calling line, while a bytes variable has to be traced to where it is assigned. The methods to check are `get`, `post`, `put`, `patch` and `delete` on the SDK client, and the argument that carries the value is `body=`.

```bash
rg -n -F "body="
```